**Q: My shell script needs to react differently to "not logged in" versus "server down" when calling the MCP Inspector CLI. Do I have to grep the error text?**

No, switch on the exit code, since each non-zero exit maps to a stable failure class. Code `3` means authentication failed or is required, and code `4` means the server is unreachable. Send stderr to a file so that the JSON error envelope is available for every other case:

```bash
if out=$(mcp-inspector --cli "$URL" --transport http --method tools/list 2>err.json); then
  echo "$out"
else
  case $? in
    3) echo "needs auth: run the web inspector once to sign in" ;;
    4) echo "server unreachable" ;;
    *) jq .error < err.json ;;
  esac
fi
```

The default branch prints the envelope's `error` object, which always has `code` and `message`.